A vendor of library catalog software keeps several packages in one GitHub repository. General agent instructions are in a top-level `skills/` folder, and search-specific ones are in `packages/search/.claude/skills/`. The agent ignores the general set, and the search set turns up only now and then.

When a Claude Managed Agents session on a cloud sandbox mounts a repository through a `github_repository` resource, the scan at session start looks in one place: `.claude/skills` at the repository root. A `skills/` directory outside `.claude` is not discoverable. Neither is a `.claude/skills` inside a package subdirectory, although skills there can still surface when the agent reads files under that subtree, which fits the occasional appearances.

To have every skill discovered at startup, the vendor moves each one to `.claude/skills/<skill-name>/SKILL.md` at the root, commits the move and starts a new session.